CodeRabbit, an AI code review platform, studied AI-generated pull requests across its customer base. The most frequent failure mode the team found was code that compiled and passed tests yet still didn't solve the problem it was built to solve. Anthropic reported this finding in its May 27, 2026 article "How CodeRabbit used Claude to build an agent orchestration system."